**Q: I only fetch event history inside my reconnect handler. The first connection to a Claude Managed Agents (beta) session can just stream, right?**

Use the same routine for every connection, the first one included. The SSE stream delivers only events that occur after it opens, so anything earlier reaches you through history alone. The routine is called the consolidation pattern, and in Python it starts with the stream so that the two overlap:

```python
stream = client.beta.sessions.events.stream(session_id=session_id)
history = client.beta.sessions.events.list(session_id=session_id)
```

Emit the history events first and the stream events second. Because of the overlap, an event can appear in both, so track each `event.id` and drop repeats. Skip history events with an empty `processed_at` without recording their IDs, since the stream sends those once they are processed.